**Q: If a model has been pretrained on a huge amount of text, shouldn't it already follow instructions well? Why the extra training steps?**

Pretraining alone doesn't get you there. Autoregressive models, such as the one underlying Claude, are pretrained to predict the next word from the previous text. Models at that stage are not inherently good at answering questions or following instructions, and getting the behavior you want from them often takes deep skill in prompt engineering.

Two techniques refine them. Fine-tuning trains the model further on additional data, and RLHF (reinforcement learning from human feedback) trains it to behave consistently with human preferences. Together they make pretrained models more useful across a wide range of tasks.